**Q: Compile error after bumping the Claude Agent SDK for TypeScript. I store the result of `setPermissionMode()` as `Promise<void>`. What broke?**

The return type changed in version 0.3.332. `Query.setPermissionMode()` was changed to resolve with `{ mode }`, where `mode` is the permission mode now in effect, or with `undefined`. Code that holds the method's promise as `Promise<void>` stopped compiling at that release.

Drop the `Promise<void>` annotation and handle both outcomes. Here `q` is your `Query` object:

```ts
const result = await q.setPermissionMode('acceptEdits');
if (result !== undefined) {
  console.log(result.mode); // the mode now in effect
}
```

Check for `undefined` before reading `mode`, because the promise can resolve without the object.